**Q: With Zoom User OAuth, I think I just list the scopes in the authorize link, separated by spaces. Is that it, and what will my users see?**

That's right. The OAuth skill of the partner-built Zoom plugin (Anthropic's knowledge-work-plugins repository) says User OAuth and Device Flow request scopes during authorization, through a space-separated `scope` parameter that sits alongside `response_type`, `client_id` and `redirect_uri`:

```javascript
const authURL = new URL('https://zoom.us/oauth/authorize');
authURL.searchParams.set('response_type', 'code');
authURL.searchParams.set('client_id', CLIENT_ID);
authURL.searchParams.set('redirect_uri', REDIRECT_URI);

// Request specific scopes (space-separated)
authURL.searchParams.set('scope', 'meeting:read user:read recording:read');
```

The user then sees a consent screen stating what your app wants to do. For these three scopes it lists viewing their meetings, profile and recordings, with Deny and Authorize buttons below.